An events producer plans a virtual conference whose back end runs entirely on Linux servers. Her checklist for the developers includes recording, broadcasting, captions, text messages and playing custom media into sessions, and she worries that Linux might be missing some of these.

The Zoom plugin's video-sdk/linux skill has a feature table for the Zoom Video SDK, and it lists full Linux support for eight items: session management, raw audio in PCM format, virtual camera/mic, cloud recording, live streaming, live transcription, the command channel and chat. Each entry links to its own example guide.

That matches her checklist. The skill describes cloud recording as saving sessions to Zoom cloud, live streaming as going to RTMP endpoints, live transcription as real-time speech-to-text, and the virtual camera/mic as the way to inject custom media. One difference remains for her developers: raw YUV420 video is the only rendering option on Linux.